**What order do I do things in to scrub text that's still sitting in a live memory? Redact first, then fix it?**

Reverse that. Claude Managed Agents memory stores (beta) don't allow redacting the current head, meaning the latest version, of a memory that still exists. First move the head by writing a new version, or delete the memory outright. Then redact the version that held the old text. In the Python SDK, with `mem` as the memory and `version_id` as the version to scrub:

```python
client.beta.memory_stores.memories.update(
    memory_id=mem.id,
    memory_store_id=store.id,
    content="Always use 2-space indentation.",
)
client.beta.memory_stores.memory_versions.redact(
    version_id,
    memory_store_id=store.id,
)
```

Deleting the memory alone isn't enough, because versions belong to the store and outlive a deleted memory.